New steps keep landing one line too high in the procedures that a pottery studio's glazing assistant saves. The handler puts added text above the numbered line. In the Claude API's memory tool, used here with `claude-haiku-5-5`, the `insert` command means the opposite: `insert_text` goes after line `insert_line`.

```json
{
  "command": "insert",
  "path": "/memories/glaze_steps.txt",
  "insert_line": 2,
  "insert_text": "Wax the foot ring\n"
}
```

This text belongs below line 2 and becomes line 3. A value of `0` places text at the very beginning. The valid range is `[0, {n_lines}]`, where `{n_lines}` is the file's line count, so a five-line file accepts 0 through 5. For a request with 9, the application's handler should return:

```text
Error: Invalid `insert_line` parameter: 9. It should be within the range of lines of the file: [0, 5]
```

A successful insert returns `"The file {path} has been edited."`